**Q: I cleaned every secret out of my environment variables, so my local MCP servers have no credentials to steal anymore. Correct?**

Not quite, because files count as credentials too. Directories such as `~/.ssh` and `~/.aws` are credentials stored on disk, and a local Model Context Protocol (MCP) server is an ordinary process that can read whatever your account can read. Cleaning up environment variables closes one path and leaves those directories exposed. What actually puts them out of reach is process isolation, for example running the server in a container whose only mount is the directory it is meant to work on.